Copying settings forward is how a phishing-analysis team usually upgrades. It has a chat front end that calls the Messages API on the Claude API, plus a background investigator built on Claude Managed Agents. Both configurations contain `speed: "fast"`, and both are moving to Claude Mythos 5.2, which is available only to organizations verified through Anthropic's verification programs.

The front end can keep the setting. Claude Mythos 5.2 supports fast mode in Messages API requests, and on the Claude API it costs the same as fast mode for Claude Fable 5.2: $16 USD per million input tokens and $80 USD per million output tokens.

The investigator has to lose it. `speed: "fast"` must be removed in Claude Managed Agents, where it appears in the agent's `model` object. It must also go on any platform or hosting option where fast mode's availability list doesn't include the model being moved to.